A privacy program manager is meeting a product team about a new feature. She already knows which fields it collects and where they are stored, but she wants the team to think about how the feature could hurt the people whose data it uses. The pia-generation skill, part of the privacy-legal plugin in Anthropic's claude-for-legal GitHub repository, gives her four intake questions under the heading "What could go wrong":

- If this data leaked, what's the harm to the person?
- Could this data be used to discriminate, even accidentally?
- Would users be surprised this is happening?
- Is there an opt-out? Should there be?

The skill treats a Privacy Impact Assessment (PIA) as a captured conversation with the product team, so these answers are gathered before any writing starts. They can be asked conversationally, since the intake is not a form to send out.